Rosa Alcaraz inherits an internal inventory server that a former colleague built on the Model Context Protocol (MCP). Its notes say it uses the HTTP+SSE transport from protocol version 2024-11-05. She has been asked to modernize it and wants to know which transport took over from that one.

The successor is Streamable HTTP. MCP introduced it in protocol version 2025-03-26 as the replacement for HTTP+SSE. In revision 2026-07-28 of Streamable HTTP, the server exposes a single HTTP endpoint that accepts POST and answers each request with either one JSON object or a Server-Sent Events (SSE) stream scoped to that request.

Rosa also has to decide which protocol revision to target. Streamable HTTP behaved one way from 2025-03-26 and changed in revision 2026-07-28, which removed the GET stream endpoint and protocol-level sessions.